Trading answer quality for speed in a Claude application calls for two numbers per change: the eval score and the time. Placed next to today's score and time, they show how much was gained and how much was given up, and the developer decides from them which changes to apply. The `/claude-api latency-optimize` workflow reports results this way when the quality limit is set to "Allow a quality drop".